**Failed chart job: can I return the partial image?**

*Our plotting tool sometimes fails halfway through. I'd like Claude to see the half-drawn chart along with the error text. I'm using `status: "failed"`, not `is_error`, so the text-only rule shouldn't apply, right?*

It does apply. The Claude Messages API treats both markers the same way: a `tool_result` with `status: "failed"` or with `is_error: true` may hold only text in `content`. Any block of another type, an image included, produces the 400 error ``all content must be type `text` if `is_error` is true``, and the API returns it before calling Claude.

Remove the image and describe the failure in words, for example, which series was being drawn when the job stopped.